**Q: Java SDK, Claude Managed Agents: how do I change an existing agent's system prompt?**

Call `update` on the beta agents service. It takes the agent ID as the first argument and an `AgentUpdateParams` object carrying the agent's current version plus the field you want changed. Here `client` is your Anthropic client and `agent` is the object returned earlier by `client.beta().agents().create(...)`:

```java
import com.anthropic.models.beta.agents.AgentUpdateParams;

var updatedAgent = client.beta().agents().update(agent.id(), AgentUpdateParams.builder()
    .version(agent.version())
    .system("You are a helpful coding agent. Always write tests.")
    .build());
```

Three pieces of information go in: `agent.id()` names the agent, `.version(agent.version())` supplies its current version, and `.system(...)` holds the new prompt. Agents are immutable per version, so this change creates a new version.